**Troubleshooting: cache diagnostics on the Claude API returns no useful reason**

Cache diagnostics is an opt-in feature, available on some platforms, that compares consecutive Claude API requests server-side to explain a prompt-cache miss without payload logs. It needs a `diagnostics` object on every request. The first request carries `previous_message_id: null`, and each later one carries the `id` of the response before it. The entries below cover what may come back.

**The reason type names model, system, tools or message history.** The comparison worked. On later turns, `diagnostics.cache_miss_reason.type` identifies the area where the two requests parted, so examine the code that builds that part of the request.

**The result is `previous_message_not_found`.** No comparison took place. Three causes are typical: the earlier request omitted the `diagnostics` object, it ran in a different workspace, or it is too old. The first cause is why the object belongs on every request, including the opening one.

**The result is `unavailable`.** Here too nothing was compared, so the value says nothing about whether the prompts match.

**The response shows `diagnostics: null`.** Nothing diverged before the last breakpoint, meaning the last `cache_control` marker. This is not proof of a cache hit. Look at `cache_read_input_tokens` in the response `usage` object, which counts the tokens actually served from cache.

**The response shows `{"cache_miss_reason": null}`.** The comparison was not ready when the response was produced. Check the next turn for an answer.

The two null shapes look alike and mean different things: a null `diagnostics` reports that no divergence was found, while a null `cache_miss_reason` inside the object reports that no verdict exists yet.